Lena sends scanned floor plans to Claude for a renovation firm and wants a say in how the server alters each picture before the model sees it. Her request builder also emits `{}` for unset options, and she worries that this might switch something off.

Image blocks in the beta Claude Messages API (`POST /v1/messages`) have an optional `transformations` field. It configures the transformations the server applies to that image before the model observes it. Each key names a condition for which the server transforms images, and its value selects the transformation applied. Any key she omits keeps its default behavior.

Her empty object is harmless, since it is equivalent to leaving the field out:

```json
{
  "type": "image",
  "source": {"type": "url", "url": "https://example.com/plan.png"},
  "transformations": {}
}
```